Years ago, Greta circulated an NDA checklist as a spreadsheet at her publishing company, and within months every reviewer had a slightly edited copy. Now she has saved her review process in Claude as a skill, a stored workflow, named `nda-first-review`, and she worries that sharing it will end the same way.

Shared skills in Claude are view-only. A reviewer who receives Greta's skill turns it on, types `/nda-first-review`, and runs the steps she wrote. That keeps the resulting reviews in the same format across the team, whichever colleague runs one on an incoming NDA. Greta can share the skill with the other reviewers on Team and Enterprise plans, provided skill sharing hasn't been turned off for her organization.